# Which images should the `cma-sandboxes` chart pull?

The `cma-sandboxes` Helm chart runs the self-hosted sandboxes of Claude Managed Agents on Kubernetes with two images, one for the dispatcher and one for the sandbox pod. There are four ways to supply them.

**Published images by tag.** This needs no `image` settings at all. The chart's version is the release's version, and the chart uses it as the tag of both images, pulling from `us-docker.pkg.dev/anthropic-public-registry/sandboxes`.

**Published images by digest.** Choose this when the cluster should pull exactly the images of a release. Copy the two digests listed in the release's notes into `image.dispatcherDigest` and `image.sandboxDigest`. The chart refuses one digest without the other. With both omitted, the pull goes by the release's version tag.

**A mirror.** When the cluster pulls from your own registry, push both images there and name it in `image.registry`. Add `image.tag` only if their tag differs from the release's version.

**Images you built.** Check out `anthropics/anthropic-cli` at the release's tag, `sandboxes-v<version>`, build both images, and push them under that version:

```sh
TAG=<version>   # the release's version, which is the chart's
docker buildx build -f sandboxes/dispatcher/Dockerfile -t "REGISTRY/cma-dispatcher:$TAG" --push sandboxes
docker buildx build -t "REGISTRY/cma-sandbox:$TAG" --push sandboxes/image
```

Then set `image.registry` to that registry. The two builds take different contexts: the dispatcher builds from `sandboxes` with an explicit Dockerfile path, and the sandbox image builds from `sandboxes/image`.

Outside the last two cases, leave `image.registry` and `image.tag` alone, since they exist only for mirrors and self-built images.